After shipping a fix to a delivery-dispatch agent on Sonnet 5.5, an engineer wants a number that shows whether Claude is still losing its earlier reasoning. Her first script counts affected API requests, and the total looks alarming.

That count is the wrong unit for preserved thinking, the Claude API check that rejects replayed `thinking` blocks once the conversation before them has been changed. A single stale block fails again on every later request that replays it, so one early edit in a long dispatch shift is counted many times over and the damage is overstated. The unit to measure is conversations that keep their reasoning. For each conversation, the script should record two things: whether it broke, and at which turn. Comparing that per-conversation count before and after the change tells her whether the fix worked.